**Q: One of our organization's hooks drops a tool from Claude Code's `tool.list`. I assume a developer's own plugin can put it back if its hook happens to run at the right point in the chain. Correct?**

That's mistaken when the sec-default mod, Claude Code's security default for organizations, is seated. A tool that a hook in the organization's tiers (prepend or append) removed stays removed, and a tool such a hook added is listed as those tiers listed it. This holds whatever a person's plugin lists and whichever order the hooks ran in.

One limit applies: a plugin the organization seats ahead of sec-default runs outside it, so sec-default holds no tool that plugin adds.